# Listing the resources of a Managed Agents session

List Session Resources is a beta endpoint of the Claude API that answers one question: which resources belong to a given Managed Agents session? The request is a `GET` to this path:

```
GET /v1/sessions/{session_id}/resources
```

There is a single path parameter. `session_id` is a string, and it names the session whose resources you want to see, so each call covers one session.

## What comes back

The response has two top-level fields. The first, `data`, is an array of `BetaManagedAgentsSessionResource` objects, and the API orders them by `created_at`. The second, `next_page`, is an optional field that holds either a string or null.

The `data` array can hold resources of different kinds side by side. Anthropic's example response has two entries, one with the type `file` and one with the type `github_repository`. Five fields appear on both entries:

| Field | `file` entry | `github_repository` entry |
|---|---|---|
| `id` | `sesrsc_011CZkZBJq5dWxk9fVLNcPht` | `sesrsc_011CZkZCKr6eXym1gWMPdQiu` |
| `type` | `file` | `github_repository` |
| `mount_path` | `/uploads/receipt.pdf` | `/workspace/example-repo` |
| `created_at` | `2026-03-15T10:00:00Z` | `2026-03-15T10:00:00Z` |
| `updated_at` | `2026-03-15T10:00:00Z` | `2026-03-15T10:00:00Z` |

Both example IDs begin with the prefix `sesrsc_`. These IDs identify the resources themselves and are distinct from the `session_id` that goes into the request path. Because the two kinds share one array, `type` is the field that tells a client which kind of entry it is reading.